Priya, who runs operations at a small advisory firm, is checking whether an assistant's reply after preparing an estate meeting document covered everything it should. The estate-and-tax-brief skill in Anthropic's Claude for Financial Advisors plugin, which compares a household's estate plan against how its accounts are actually titled, gives her a checklist. After writing the brief to a file, the skill tells Claude to open the chat with the brief's Executive Summary and then close with one short set of three things, with nothing between them:

1. Two to four directions to go deeper, named plainly (fewer when sources never answered).
2. The format question: would the advisor like the brief converted to .docx or .pdf?
3. The questions owed to the advisor about what was missing, such as a manual summary of the last meeting or a document to upload.

The instruction reads "Ask all three."